A publishing house's tool checks continuity across a long fantasy series. Its developer wrote a routine that slices manuscripts into small pieces, summarizes each, and stitches the notes together, which loses details that span books.

Claude Fable 5.2 and Claude Mythos 5.2 offer more room. Both have a 1M token context window by default, the context window being the amount of text the model can work with in a request. If the manuscripts and instructions fit within it, the tool can send them together to `claude-fable-5-2` and retire the slicing routine.

Output has its own, smaller ceiling: up to 128k output tokens for each request. A continuity report needs to stay within that figure, and a job that requires more text than 128k tokens has to be spread over several requests.